**Inner TLS in MCP tunnels: what Anthropic checks**

A request that travels through an MCP tunnel on Claude Platform (research preview) crosses three layers: the outbound connection to the tunnel edge, inner TLS from Anthropic to the proxy in your stack, and routing from the proxy to an upstream MCP server. This passage concerns the middle layer.

During inner TLS the proxy presents a server certificate and Anthropic decides whether to accept it. A rejection shows up on your side, in the proxy's log, as `tls handshake failed`. Three properties of the certificate are worth verifying when that line appears.

The first is time. An expired server certificate is refused, so its validity dates need checking.

The second is name. The certificate's Subject Alternative Name (SAN), the field that lists the hostnames it is valid for, has to match `*.<tunnel-domain>`, where `<tunnel-domain>` is the domain assigned to the tunnel. The wildcard covers hostnames under that domain such as `mcp.<tunnel-domain>` and `auth.<tunnel-domain>`.

The third is issuer. The certificate authority (CA) that signed the certificate must be registered with Anthropic, and the registration must be for this particular tunnel.

These three are the items to check first; the tunnel's certificate requirements give the full validation rules. A direct probe will not test them. Running `curl https://<proxy>:8080` fails with `wrong version number`, which is expected, because the listener is plaintext WebSocket and TLS takes place inside the WebSocket stream. Verify through a Managed Agent or the Messages API instead.